The full setup is the 15-minute option in the cold-start interview of the ip-legal plugin (anthropics/claude-for-legal). On top of what the 2-minute quick setup gathers, it adds six things: the user's real enforcement posture (aggressive, measured or conservative, with actual triggers), an approval matrix for each letter type, a brand watch list and watch service, an acceptable-use policy for open source software (OSS), an outside-counsel roster, and a portfolio register.